After a change is reverted during a move to one agent loop, the next change is not compared with it. The reverted variant holds on to its number but is skipped, and the comparison goes to the last variant that was kept. Because numbering follows the order in which changes actually get made, no number is assigned ahead of time and the field is left empty until work on the change begins. These rules come from the Worklist section of `skill/templates/PLAN.md` in Anthropic's single-agent-loop-kit.